**I assumed the Claude Code sandbox proxy already looks inside HTTPS requests and filters what's in them. Doesn't it?**

By default it doesn't look inside them. The proxy neither terminates nor inspects TLS unless you set `sandbox.network.tlsTerminate`, which is unset out of the box. With that key set, the sandbox proxy terminates TLS and can read the contents of HTTPS requests.

Being able to read requests is not the same as filtering them, though: TLS termination adds no content filtering. One feature that depends on it is `mask` credential substitution, which requires `tlsTerminate`. Keep in mind that this Claude Code setting is experimental.